A regional operations director at a restaurant group hires hundreds of hourly staff a year and wants to know which workforce software vendors have built directly with an AI lab. Anthropic's customer case study for the Claude Platform describes one: Fountain, a frontline workforce management platform. The study lists Fountain as a small company in the recruiting industry, located in North America. According to the case study, Fountain partnered with Anthropic to co-create what it calls an industry-first, AI-native Frontline Operating System. The study frames the problem this way: companies across retail, logistics, hospitality and healthcare need to staff frontline operations at a volume and speed that traditional hiring processes struggle with, while manual screening, onboarding and support tasks consume massive HR resources.